**Decision guide: is a task covered by Intralinks DealCentre AI?**

Intralinks DealCentre AI is an MCP (Model Context Protocol) server on the Claude marketplace. Its listing says the tools together allow dealmakers to query, monitor and drive an active M&A (mergers and acquisitions) data room from inside Claude instead of switching to the DealCentre web app. Those three verbs are a practical way to sort a task.

**If the aim is to query.** A user who needs a quick read on a document can have the server pull AI-generated document insights. Classification, summaries, keywords and redaction detection are the examples given.

**If the aim is to monitor.** Check the kind of deal first. Reviewing buyer and third-party document activity, namely views and downloads, is supported on advisor-side deals.

**If the aim is to drive the deal forward.** Two routes exist. A user on a buyer-side deal can submit or propose due diligence questions. A user who finds that materials are missing can create document requests (DRLs) to chase them down from counterparties.

**If the question is which tools exist.** There are ten, grouped here by the first word of each name:

| First word | Tools |
|---|---|
| get | `get_all_deals`, `get_data_room_index`, `get_deal`, `get_deal_activity`, `get_deal_contents`, `get_document_insights` |
| search | `search_deal_contents` |
| ask | `ask_deal_ai` |
| create | `create_document_request` |
| submit | `submit_question` |

Six of the ten names begin with "get", and the other four each begin with a different verb.